**Is the code execution sandbox Python-only, or are there shell utilities too? Thinking of searching through a zipped codebase.**

Shell utilities are there. Although the container behind the Claude API's code execution tool leans toward Python, Claude also runs shell commands through the `bash_code_execution` sub-tool, and the container includes command-line tools such as unzip, unrar, 7zip, rg (ripgrep), fd, bc and sqlite.

For a zipped codebase already in the container, Claude could unpack and search it in one command:

```bash
unzip project.zip && rg "TODO"
```

Keep two limits in mind. The container has no internet access, so further packages can't be downloaded at runtime. And a search that prints more than the maximum output size returns the bash error `output_file_too_large`.